**"Eligible" for zero data retention: does that hold unconditionally for Claude's bash tool, whatever model I pick?**

It comes with one condition. The bash tool is eligible for zero data retention (ZDR), but restrictions apply to the models Anthropic designates as Covered Models, so check whether your chosen model is one of them before relying on that status. The tool is also eligible for HIPAA readiness. Both statuses apply to the Messages API endpoint `/v1/messages` used with the `bash` tool.

Bash is a client-side tool run in your environment: Claude requests a command, your application executes it, and the output returns to Claude in a `tool_result` block. Because that output is sent back in the next request, redact credentials and other secrets from it first.